Claude Tag with read-only access to a GitHub repository can be asked how the code works by people in Slack. Anthropic's changelog gives a support channel or a sales channel as examples of where such questions might come from. The limit is on writing: Claude can't push changes or open pull requests, unless another grant allows it to do so.